Two moments call for asking whether an eval is sensitive enough for its job: just before the first full pass over the case set, and just before a hillclimb (round-by-round tuning of a Claude API prompt or configuration) begins its first round. Waiting longer means paying for rounds whose results cannot show the effect. Passing every review of task design, harness, metrics and grading does not remove the need, because the property being tested here is a different one, called resolution.